**Worked example: reading a Deepgram transcript before asking Claude for questions**

Suppose the first stage of the Claude Cookbook's Deepgram notebook (Python, published April 10, 2024) has run, and Deepgram's transcription of a prerecorded audio file now sits in `transcript.json`. The second stage will send that transcript to Claude to obtain suggested interview questions. Before moving on, you want to read what Deepgram heard.

The JSON file contains much more information than the words themselves. To reach the plain text, load the file with `json.load` and follow a fixed path: the `results` object, the first entry of `channels`, the first entry of `alternatives`, and finally the `transcript` field. The notebook's viewing cell does this and then prints the text one sentence per line:

```python
import json

OUTPUT = "transcript.json"

def print_transcript(transcription_file):
    with open(transcription_file) as file:
        data = json.load(file)
        result = data["results"]["channels"][0]["alternatives"][0]["transcript"]
        result = result.split(".")
        for sentence in result:
            print(sentence + ".")

print_transcript(OUTPUT)
```

`OUTPUT` names the file to inspect, and that file must already be in the content directory. Sentence boundaries come from a simple rule: the string is cut at every `"."`. Since `split` discards the separator, the loop adds a period back to each piece as it prints. A transcript reading `We left the airlock. The view was clear` would come out as two lines, each ending in a period.

If the printed text matches the recording, run the last cell. It pulls the same `transcript` string from the JSON, submits it to Claude as the user message, and prints the proposed interview questions.